Leila's conference-planning assistant streams replies from Claude Sonnet 5.5. She wants the working-out in grey and the final schedule in black, but her loop only ever looks for answer text, so the grey area stays empty.

With extended thinking on the Claude API, reasoning and answer both arrive as `content_block_delta` events, each carrying a piece of the current block. The field `event.delta.type` separates them. A `thinking_delta` holds reasoning in `event.delta.thinking`, while a `text_delta` holds final-answer text in `event.delta.text`. In the Anthropic Python SDK:

```python
reasoning, answer = "", ""
for event in stream:  # stream from client.messages.stream(...)
    if event.type == "content_block_delta":
        if event.delta.type == "thinking_delta":
            reasoning += event.delta.thinking
        elif event.delta.type == "text_delta":
            answer += event.delta.text
```

To have reasoning to show, Leila's request must set `thinking={"type": "adaptive", "display": "summarized"}`. On Claude Sonnet 5.5 the display default is `"omitted"`, which leaves the thinking text empty.